A user who wants a voice agent on the Vapi platform can type a request such as "build me an outbound agent that qualifies real estate leads, transfers hot ones to my sales team, and logs the call in HubSpot." Claude then picks and calls tools from a suite mirroring the full Vapi API, streaming back results and presenting an approve/deny step for each action that mutates state. The exchange runs over many turns and carries across sessions. This natural-language way of building and configuring voice agents is called Composer, Vapi's Claude-powered AI agent.